**Half of the snow reports are missing**

Each dawn, a ski resort's website submits a message batch to the Claude API, with one request per webcam asking for a short description of conditions. Upper-mountain requests point to snapshots by web address, and base-area requests embed the picture as base64. Today the base-area reports arrived, while every upper-mountain request came back `errored`.

The pattern matches the organization setting **Allow images and PDFs by URL** being off. While it is off, each request in a message batch that includes an image or PDF with a `url` source gets an `errored` result. Base64-encoded and `file_id` sources keep working.

The developer can resubmit the failed requests with base64 data or a Files API `file_id`. Alternatively, an organization admin can re-enable the setting on the Claude Console's **Capabilities** page, where a change can take up to an hour to apply.